**`client.beta.messages.create` in a Python prefix check test**

`client.beta.messages.create` in the Anthropic Python SDK accepts `betas`, which sends the `thinking-binding-controls-2026-08-01` beta header that `block_binding` requires. This program tests preserved thinking on `claude-opus-5-6`. It adds a system prompt on the last turn only, which changes the content before earlier thinking blocks, and prints each dropped block.

```python
import anthropic

client = anthropic.Anthropic()

user_turns = [
    "How many positive integers below 500 have exactly 6 positive divisors?",
    "How many have exactly 8?",
    "How many have exactly 10?",
]

messages = []
for turn, user_turn in enumerate(user_turns, start=1):
    messages.append({"role": "user", "content": user_turn})
    response = client.beta.messages.create(
        model="claude-opus-5-6",
        max_tokens=16000,
        thinking={
            "type": "adaptive",
            "block_binding": {"prefix_mismatch_behavior": "drop_block"},
        },
        system="Answer briefly." if turn == len(user_turns) else anthropic.omit,
        messages=messages,
        betas=["thinking-binding-controls-2026-08-01"],
    )
    messages.append({"role": "assistant", "content": response.content})
    for entry in response.input_transformations or []:
        if entry.type == "thinking_dropped":
            print(entry.type, entry.path, entry.reason)
```